`max_tokens` is easy to misread when a Claude API agent combines thinking with tools. It looks like a cap on the agent's work, but it holds for a single request, and an agent's tool loop is one assistant turn that can span many requests. Setting it therefore leaves the turn unbounded. The turn-level feature is the task budget. Claude receives a task budget as a target for the turn.